# Worked example: tracing a search task through a Python computer use loop

An application uses the Anthropic Python SDK with `claude-opus-5-6` and a `TOOLS` array containing only `{"type": "computer_toolset_20260801"}`. The task is to search for pictures of cats. The developer has prompted Claude to end every batch action (several tool calls in one response) with a screenshot, which is an alternative to having the application attach one to the batch's last result.

The agent loop, the program that moves actions to the desktop environment and results back to Claude, is this function:

```python
def sampling_loop(model, messages, max_iterations=10):
    for _ in range(max_iterations):
        response = client.messages.create(
            model=model, max_tokens=4096, messages=messages, tools=TOOLS
        )
        messages.append({"role": "assistant", "content": response.content})
        tool_results = process_tool_calls(response)
        if not tool_results:
            return messages
        messages.append({"role": "user", "content": tool_results})
    return messages
```

Here `client` is `anthropic.Anthropic()`, and `process_tool_calls` is the application's helper that runs computer actions in order and gathers their results.

**One iteration.** Suppose the response holds `left_click` at `[640, 60]`, `type` with "pictures of cats", and `screenshot`. Nothing has happened on the desktop yet, because Claude isn't connected to it directly. The loop records the assistant turn, and the helper passes each request to the tool implementations, the integration code that converts an abstract request like "take screenshot" into an actual operation in the virtual environment. The application captures two `OK` acknowledgments and one image, and returns all three `tool_result` blocks, each carrying `"toolset_name": "computer"`, in a single `user` message.

**The final iteration.** Claude later answers with text only. The helper yields no results, and the function returns `messages`.